**Q: I need to edit a credential on one of our Claude Tag Bundles. Do I PATCH it, and do the IDs go in the body?**

No to both. The Claude API's Update Bundle Credential endpoint, which is in beta, uses `POST`, and both identifiers belong in the URL path:

```
POST https://api.anthropic.com/v1/organizations/claude_tag/bundles/$BUNDLE_ID/credentials/$CREDENTIAL_ID
```

`BUNDLE_ID` is the Bundle's identifier, starting with `capp_`, and `CREDENTIAL_ID` is the credential's identifier, starting with `apc_`. The fields that you want to change, such as `display_name`, `allowed_hosts`, `path_prefixes` or `auth`, go in a JSON body. The credential, which is a secret that the Bundle holds for an outside service, keeps its identifier after the update. If any field is refused, no field is stored.